**tres-wallets-upload: unknown network names**

In the TRES Finance plugin for Claude Code, the tres-wallets-upload skill adds wallets to Tres Finance, and each on-chain wallet comes with a network name. For a network name that is unknown, the skill gives Claude three things to do: fuzzy-match the name (find the closest approximate match) to the nearest value of the TRES `ParentPlatform` enum, show a warning banner, and ask the user to confirm the match.